A technical lead at an online music school is planning the structure of a React Native lesson app. Teachers want sound, camera, text messages, sharing and recordings, and she needs to know how Zoom Video SDK organizes those features before she divides up the work.

The `zoom-video-sdk-react-native` skill from the partner-built Zoom plugin (anthropics/knowledge-work-plugins repository) describes the SDK architecture as a "provider + helper model." It also calls the React Native wrapper "helper-heavy," with helpers for audio, video, chat, share, recording, transcription and more. Its description likewise refers to the APIs as helper-based.

Each item on her teachers' list falls in an area the skill names as having a helper, so she can plan tasks by helper area. The model is covered in `concepts/sdk-architecture-pattern.md`, and the skill's references also include a Module Map at `references/module-map.md`.